Silent passes in plugin tests were closed off in two cases by Claude Code 2.1.292. If an `expect` fails inside a hook that the test itself registered, or the engine refuses a stub answer, `claude plugin test` reports a failing test. That release also dealt with hooks whose output contains `<system-reminder>` tags, escaping those tags before Claude receives them.